**What `$.model.complete` puts in a request**

`$.model.complete`, a method of the Claude Code mods API (the `$` object passed to a mod's hooks), builds a small standalone request. With a text `prompt` and neither the `tools` nor the `from` option, the request goes to the `model` the mod passes. Its system prompt is a short attribution block, followed by the mod's `system` value if there is one. The messages consist of a single user message holding `prompt`. No tools are attached, and CLAUDE.md and other project context are left out.

```javascript
const r = await $.model.complete({
  model: 'haiku',
  system: 'Reply with one word: bug, feature, or question.',
  prompt: e.args,
})
```